A chess coaching platform's developer opens the server between lessons to inspect what the agent remembers about a student and finds the folder gone. The notes are safe. In a self-hosted sandbox for Claude Managed Agents (beta), each attached memory store gets a local copy in its own directory, `/mnt/memory/<store>/`. The worker creates these directories on claiming a session and removes them when it finishes with that session or is stopped gracefully. Only the local copies are deleted, and the memories stay in the store.

To locate a directory while a session is being served, she can read the `mount_path` field on the session's memory store resource, which holds the full path, for example `/mnt/memory/user-preferences/`. Java and PHP name the field `mountPath`, while C# and Go name it `MountPath`.